**Claude spent all of `max_tokens` reasoning and never answered. Is there a way to pick up where it stopped instead of starting over?**

There is, in beta: Resumable Messages. On the Claude API, this feature lets Claude carry on with the same reasoning in another request.

It addresses the situation you hit. Thinking, the work Claude does before it writes an answer, counts toward `max_tokens`, so a long reasoning run can exhaust the limit before any answer text appears. Resumable Messages lets a further request continue that line of reasoning. The other remedies for this cut-off are a higher `max_tokens` or lower effort, the setting for how readily and deeply Claude thinks.